SEP-1686, the Tasks proposal for the Model Context Protocol (MCP) created on 2025-10-20, listed preserved native monitoring among its benefits for existing architectures. Under its design, an MCP server wraps a workflow-management system such as AWS Step Functions, and execution happens almost entirely inside that system. Existing monitoring, alerting and observability tools consequently keep working unchanged. The proposal is a historical record of the experimental tasks feature in the `2025-11-25` specification.